Reconciling Claude usage with a bill is easier when exported data closely matches the invoice, and evaluating Claude spend next to other costs calls for getting that data into finance systems, business intelligence tools, or internal dashboards. Claude Enterprise has a feature for each need. The exports, along with a breakdown of spend by person, team, and model, come from usage analytics, while the connection to outside systems comes from the Analytics API, which carries the same data.